**`threading.Thread` and the reader loop in an async tools client (Python)**

`threading.Thread` separates reading from working in a Python client for a Claude Managed Agents session created with `async_tools={"type": "enabled"}`. One loop reads events and dispatches them. Each approval runs `confirm` in a thread of its own, and each execution of a custom tool (a tool that client code runs) runs `run` in another. Both functions deliver their own reply through `client.beta.sessions.events.send`, so the loop goes straight back to the stream. Calls can overlap in time, so guard any state that the tools share.

```python
threading.Thread(target=confirm, args=(event,), daemon=True).start()  # approval
threading.Thread(target=run, args=(event,)).start()  # custom tool
```